Arjun's team hosts its code on GitLab. When Claude Code opened a merge request for him with GitLab's `glab` command-line tool, he had to expand the output to find the number. He also tried `/install-github-app` in the repository, hoping it would set up automation.

Claude Code 2.1.259, released September 2, 2026, addressed both. It added recognition of `glab mr create`, `merge`, `close`, `reopen`, `note` and `update`. When those commands run, the merge request shows as `MR !N` in the collapsed tool summary, where N is its number, and the MR badge in the footer refreshes.

The release also improved `/install-github-app`. Run inside a GitLab repository, it explains that it is GitHub-only and points to the GitLab CI/CD docs. Arjun should follow those docs for automation, because the command does not serve GitLab.